**From a recognized problem to a new MCP group**

Some problems in the Model Context Protocol (MCP) project are widely acknowledged and call for coordinated work to solve. That situation is the stated reason for forming a working group. The project's other group type, the interest group, serves to identify and discuss a problem, whereas a working group builds the solution and produces output such as Specification Enhancement Proposals (SEPs) or reference implementations.